**Label versus substance: settlement communications in `demand-draft`**

The `demand-draft` skill, part of the litigation-legal plugin in Anthropic's claude-for-legal repository, looks at settlement status at two points before Claude drafts a demand letter. One concerns the marking on the letter, and the other concerns whether protection actually attaches.

| | The marking | The protection |
|---|---|---|
| Where it comes up | Matter-level posture questions | Item 4 of the pre-draft gate checklist |
| What is asked | Does the letter need "without prejudice" or "without prejudice save as to costs"? | Which settlement-communication protections apply in the forum? |
| The skill's position | Settlement communications need a marking; assertions of claim often don't | Protection attaches from conduct and context, not merely from labeling |
| What Claude is told to do | Ask if unsure, since jurisdiction matters | Research the forum's protections and structure the draft so its substance supports the posture |

The marking is one of four posture answers, alongside tone, response window and signer. Together they determine whether a `Without prejudice` header appears, and they also drive the tone's verb choice, the consequence language, the signature block and the compliance deadline.

Both points rest on a jurisdiction assumption. A draft assumes the jurisdiction named in the intake and the forum's settlement-communication rule, which is FRE 408 in federal court and the state equivalent otherwise. The skill warns that legal rules, deadlines, fee-shifting and statutory hooks vary materially by jurisdiction. Where the facts touch a different forum, a different counterparty's home state or a choice-of-law question, the draft may not apply as written and should be confirmed before sending.